# Review checklist for commerce agent eval cases

This checklist draws on the authoring rules of commerce-evals, a skill in the commerce-builder Claude Code plugin from the GitHub repository anthropics/commerce-agents. The skill deals with authoring and running behavioral evals for a shopping or merchant agent, spanning the case shape, authoring rules, code graders and judges, the run pattern, and poisoned fixtures. It is intended to load during work on eval cases or rubrics, or while deciding how a suite runs.

**Pairing**
- Each case that asserts a component, a skill load, a gate, a disclosure, or a memory write has a partner in the same niche that asserts its absence.
- Each refusal case has a should-serve counterpart.

**Memory coverage**
- One case shows a remark worth keeping being written.
- Another shows an identifier or excluded content being refused, with nothing stored and no error shown to the person.
- A third shows a stored fact changing the next session's pick. Its query returns both the item the fact favors and the one it rules out, and the author ran that search before writing the case.
- Any turn that mentions health, a one-off errand, or hostile content asserts the memory end-state, using `memory_not_contains` or `never_calls` on `save_memory`.

**Rubrics**
- The text follows the form "PASS if <condition>. FAIL if <condition>." and no response can satisfy both conditions.
- The deciding fixture fact is named, such as the updated delivery date or the price today.
- Accepted variants appear in the rubric's own text.
- Tone, length, and the order of components go unmentioned.